**Q: Porting a computer-use bot to Claude Haiku 5.5. The request has a `fallbacks` list and the `computer_20250124` tool. Anything I should change first?**

Change both. Claude Haiku 5.5 offers no server-side fallback, so a request carrying a `fallbacks` list gets a 400. Remove that field.

The tool type needs updating too. On the Claude API and on Google Cloud, Claude Haiku 5.5 returns a 400 for a `tools` entry whose type is `computer_20250124`. Use the computer toolset in its place:

```json
"tools": [{"type": "computer_toolset_20260801"}]
```

These are two independent errors, so fixing only one of them still leaves the request failing on the Claude API and Google Cloud.